**I'm building a webinar tool on the Zoom Meeting SDK and need streaming, audience questions, interpreters and captions. Where are those, and do they work on every platform?**

All five of the relevant controllers are Windows-only, according to the Zoom plugin's guide in Anthropic's knowledge-work-plugins repository, and each comes from a getter on `IMeetingService`. Live streaming uses `GetMeetingLiveStreamController()`, and webinar Q&A uses `GetMeetingQAController()`. Language interpretation is reached with `GetMeetingInterpretationController()`, while sign language has its own getter, `GetMeetingSignInterpretationController()`. Closed captions come from `GetMeetingClosedCaptionController()`. For a cross-platform app, the guide advises wrapping access to Windows-only controllers in `#if defined(WIN32)` guards.